**What all MCP Events results have in common**

A developer building responses for the Model Context Protocol (MCP) Events extension follows one convention whichever of the extension's results is being returned. SEP-3415 (created 2026-10-05) applies it across the whole extension, which is defined from protocol revision `2026-07-28` onward. The type is always the standard `Result`, and the field it always carries is `resultType: "complete"`.